Choose programmatic tool calling over traditional tool use on the Claude API when one workflow has to call tools many times. Traditional tool use sends each call on a round trip through the model. With the programmatic approach, Claude writes a script, runs it in a code execution container, and the script invokes your tools. Claude is not sampled between those calls, which reduces latency. The feature needs the code execution tool at version `code_execution_20260120` or later and a supported model, such as claude-opus-5-6.